**Signaling LLM sampling support from an MCP client**

A Model Context Protocol (MCP) client that can sample from an LLM says so with a single capability field, where an empty object is enough for baseline support. Optional `context` and `tools` sub-fields can be added to it. SEP-2577 deprecated the capability as of protocol version 2026-07-28, with at least twelve more months in the specification. The field belongs to `ClientCapabilities` and is called `sampling`:

```ts
sampling?: { context?: JSONObject; tools?: JSONObject };
```